**Which MCP server an auto-connect access token covers**

An access token issued through auto-connect is limited to the MCP server that the token request asked for in its `resource` parameter. Lacking that parameter, the authorization server turns to the signed assertion and limits the token to a server listed in the `resource` claim. When both are missing, the request isn't failed on this point. These rules belong to the Resource check of Enterprise Managed Auth, the formal name for auto-connect, which lets organizations on Claude Team and Enterprise plans connect users to a connector without OAuth consent screens.